**Q: Which levers make the cut for a measured latency search on a Claude API workload, and how careful must I be about dropping one?**

Include every lever (a setting or change that may reduce the wait) that fits the workload's shape, anything that was specifically asked for, and any newer lever that has appeared.

Be strict about one kind of exclusion. Before marking a lever "not available", confirm that on the lever's current documentation page. A cached availability table is never enough evidence by itself. The reason is that a skip is the one decision the eval never gets to correct: a lever left out is never measured, so a wrong call goes unnoticed. Each excluded lever is listed in the plan with its reason.